When Claude should work autonomously while an application trades events with it, the Claude Platform product for the job is Claude Managed Agents. The developer writes an agent definition and opens a session, and events pass in both directions during the work. A newcomer who plans to run the service on their own infrastructure can begin directly with self-hosted Managed Agents and skip the version that Anthropic hosts.